# Code review: a labeling handler for the email-agent demo

A contributor submitted this TypeScript action handler for the email-agent demo in the anthropics/claude-agent-sdk-demos repository, as a simplified variant of the example urgent-support action that marks every email it finds. Its `parameterSchema` declares `hoursBack` with `default: 24` and `required: []`.

```typescript
const { hoursBack } = params;
const emails = await context.emailAPI.searchWithGmailQuery(
  `to:support@company.com newer_than:${Math.ceil(hoursBack / 24)}d`
);
for (const email of emails) {
  await context.addLabel(email.messageId, "URGENT");
}
return { success: true, message: "Done" };
```

**Default.** The example templates give an optional parameter's default twice, in the schema and again when destructuring. Write `hoursBack = 24`.

**Field name.** Search results are read through snake_case fields: `message_id`, `subject`, `body_text`, `from_address`, `received_at`. Change `email.messageId`.

**Marking.** The example action follows `addLabel` with `starEmail` for each urgent email.

**Result.** The example, which modifies mail, returns `refreshInbox: true` and the counts `totalChecked`, `urgentFound` and `vipCount` in `data`. The read-only CEO summary action omits the flag, but this handler changes mail.

**Errors.** Wrap the work in try/catch, log progress, and return a failed result instead of rethrowing.

```typescript
const { hoursBack = 24 } = params;
try {
  const emails = await context.emailAPI.searchWithGmailQuery(
    `to:support@company.com newer_than:${Math.ceil(hoursBack / 24)}d`
  );
  context.log(`Found ${emails.length} support emails`);
  for (const email of emails) {
    await context.addLabel(email.message_id, "URGENT");
    await context.starEmail(email.message_id);
  }
  return {
    success: true,
    message: `Labeled ${emails.length} support emails`,
    data: { totalChecked: emails.length },
    refreshInbox: true
  };
} catch (error) {
  context.log(`Failed to label urgent support emails: ${error}`, "error");
  return {
    success: false,
    message: `Failed to label urgent emails: ${error.message}`
  };
}
```